An orchestrator that starts one container per session on a Claude Managed Agents self-hosted environment needs to receive queued work items without executing their tools itself. In the TypeScript SDK, the class for this is `WorkPoller`, imported from the beta environments helpers and given the client, the environment ID, the environment key and an `autoStop` setting:

```typescript
import { WorkPoller } from "@anthropic-ai/sdk/helpers/beta/environments";

const poller = new WorkPoller({ client, environmentId, environmentKey, autoStop: false });
```

Python code reaches the equivalent through a client method, `client.beta.environments.work.poller(environment_id=, environment_key=, drain=, block_ms=, reclaim_older_than_ms=, auto_stop=)`.